**Why a dynamic workflow catches small wording differences**

A Claude Code dynamic workflow, a script that Claude writes to orchestrate subagents, can catch mismatches that a single rushed agent often glosses over. In the Claude Cookbook fact-check, claim 6 of the draft says "the fastest-growing", while the TechPedal article says "one of the fastest-growing online cycling retailers". A dedicated verifier with nothing else in its context, followed by a skeptic agent that challenges confirmations, is much harder to slip past. The precision comes from the workflow's structure and not from a smarter model.